A hobbyist developer has an idea for a small web project and wants to put it on Val Town. She works with Claude already and would like a single add-on that covers the job from writing the code to getting it deployed, instead of hunting for separate pieces.

The Claude marketplace lists a plugin called Val Town for this purpose. Its description reads "Build and deploy on Val Town." The plugin packages two things together: the Val Town MCP server and a set of platform skills. Because both arrive in one bundle, installing the Val Town plugin gives her the server and the skills at once. The listing on claude.com, under the marketplace's plugins, offers an install option and a link to view the plugin's source, so she can look at the code before adding it.